At a tailoring shop, a Go program claims each job, copies a few fields into its own struct and launches the worker. Jobs for the pattern-drafting agent, which keeps notes on cutting techniques, all fail.

The struct omits the work item's `Secret` (the C# and Go name; `secret` elsewhere). On self-hosted Claude Managed Agents (beta), a worker with memory support enabled fails a work item that arrives without this value when the session has memory stores attached. It does not fall back to running the session without memory.

When your own code launches the worker, forward the work item's secret to it. Turning memory support off with `-1` for `MemorySyncInterval` is no remedy: the session would run without its stores while its system prompt still describes them.